A computer science student follows an old blog tutorial to build a haiku bot for a class demo. The tutorial offers a choice between Claude 1 and a Claude Instant model, and the student cannot get either choice working despite rechecking the API key and the code.

The tutorial's model choices are out of date. Anthropic retired the Claude 1 and Instant models on November 6, 2024. The deprecation of the Claude 1 models had been announced earlier, on September 4, 2024.

The fix is to change the model named in the request. The student can call the Models API, the Claude API feature for querying available models and validating model IDs, choose a model from what it returns, and put that ID in the bot where the tutorial named Claude 1 or Instant.